Sixty characters or less for the headline, 100-150 words for the introduction, 3-5 body sections, 75-100 words for the conclusion and under 160 characters for the meta description: these are the length targets for a five-part blog post. The primary keyword belongs in both the benefit-driven headline and the meta description, while the conclusion carries the key takeaways and a call to action. This template comes from `content-creation`, a skill in the marketing plugin of Anthropic's knowledge-work-plugins repository.